An agent built with the TypeScript Agent SDK does not get Claude Code's system prompt automatically; the default is a minimal prompt. To use Claude Code's prompt, request the `claude_code` preset, and put any extra instructions in its `append` field. To write your own prompt instead, supply a plain string. Both choices are made through the `systemPrompt` option.

```typescript
const custom = { systemPrompt: "You review pull requests for a TypeScript library." };

const claudeCode = { systemPrompt: { type: "preset", preset: "claude_code" } };
```